A manufacturing group spun off one of its divisions, and Oskar's internal directory still lists that division's Claude organization under the parent. He updates the directory by hand and would like it to notice departures automatically.

The activity feed of the Claude Compliance API (`GET /v1/compliance/activities`) has a type for this: `parent_organization_child_detached`, recorded when an organization is detached from its parent organization. `parent_organization_id` names the parent that it left.

To learn which organization left, Oskar should read `detached_organization_uuid`. The older field, `detached_organization_id` (for example "org_01HX..."), is deprecated in its favor. The UUID field is not set on events recorded before it existed, so a Python sync that covers old history needs a fallback:

```python
org = activity.get("detached_organization_uuid") or activity["detached_organization_id"]
```

He can limit the request to these events by passing the type in `activity_types[]`.